# Dashboard anomaly: one Claude API service logs 5-minute cache writes, its twin logs none

**What the metrics show.** Two services call the Claude API with code execution, a server tool. Service A marks its prompt with `cache_control`, always with a 1-hour TTL (time to live), yet its response `usage` reports tokens under `cache_creation.ephemeral_5m_input_tokens`. Service B sets no markers and gets no automatic caching during its tool loop.

**Why A writes 5-minute entries.** When prompt caching is enabled and Claude uses a server tool such as web search, web fetch or code execution, the API adds its own breakpoint on the tool result before it runs the next iteration of the agentic loop. Later iterations of that request then read the growing prefix from cache rather than processing it again. This automatic breakpoint always has the default 5-minute TTL, whatever TTL the developer's own markers use. Service A's numbers are expected and point to no misconfiguration.

**Why B gets nothing.** The automatic breakpoint is conditional: the request must already hold at least one `cache_control` marker. Service B has none, so the API adds none.

**Remedy for B.** Mark the final entry of the `tools` array. That one marker caches every tool definition from the first through the marked one, and it also satisfies the condition for automatic caching of server tool results. The last entry might look like this:

```json
{
  "name": "save_report",
  "description": "Store a finished analysis report",
  "input_schema": {
    "type": "object",
    "properties": {
      "title": { "type": "string" }
    },
    "required": ["title"]
  },
  "cache_control": { "type": "ephemeral" }
}
```

After the change, service B can also show 5-minute cache writes whenever Claude uses code execution.